**`--mode error` in the preserved-thinking probe**

`--mode error` switches the self-test of `drop_block_probe.py` to the error path of the Claude API's preserved-thinking check, which validates `thinking` blocks against their history on models such as Claude Fable 5.1:

```text
python3 shared/preserved-thinking-migration/drop_block_probe.py --self-test --model <the target model id> --yes --mode error
```

With this flag the Python probe's replay with an edited first user message should come back as a 400. Without it, that same replay is expected to produce a `thinking_dropped` entry in `input_transformations`.